Google Cloud Storage holds the customer-owned bucket for Enterprise Frontier Safeguards (EFS), in beta, on Claude Models on Google Cloud (Anthropic managed). Set up a new bucket that serves this organization alone, or use the organization's bucket if it already has one. From the time a workspace uses the bucket, it's tied to the organization and you can't delete its storage destination, so treat the tie as permanent. Ask your Anthropic account team first if you want to move to another bucket.